**Q: Hi! Streaming question. I asked for `claude-fable-5`, but the very first event says another model, and no `fallback` block ever shows up. Is this a bug?**

That pattern fits sticky routing. With the Claude API's server-side fallback beta (`server-side-fallback-2026-07-01`), after a fallback model has answered a refused request, later requests for that conversation that set `fallbacks` go straight to it. On a streamed request, the routing applies before the stream opens, so `message_start` already names the fallback model. Claude Fable 5 didn't run on that turn, so there was no handover to mark. In `usage.iterations` you'll find a `fallback_message` entry and none for the requested model. A refusal before any output also names the fallback model in `message_start`, but a `fallback` block follows it.